Anthropic's HIPAA Implementation Guide, available at https://trust.anthropic.com/resources, describes the requirements and covered features for HIPAA readiness, the arrangement for protected health information (PHI). Customers of Claude in Microsoft Foundry use it alongside a request for the HIPAA configuration, which must be enabled on their Azure subscription. That request goes through the Anthropic account team. The configuration is one prerequisite among several; Business Associate Agreements are also required.